Before sending more traffic to the Claude API, a team may want to know whether its earlier usage ran near its limits or far below them. A limit alone doesn't answer that, and neither does a usage history alone, since the answer lies in the comparison. The team pulls its past usage from the Usage and Cost Analytics API, then sets it against the limit values configured for the organization. Those values are supplied by the Rate Limits API in the Claude Admin API, called with Admin API credentials.